**Q: I'm a paralegal, and our attorney says the §8 for one of our marks went in. If I report that to the ip-legal portfolio skill, what gets recorded?**

That is a manual update under `/ip-legal:portfolio --update`, from Anthropic's claude-for-legal repository. The skill tells Claude to set the matching deadline to `status: filed`, record `filed_date`, and compute the next deadline in the asset's lifecycle. After a §8 trademark declaration, the skill gives that as the §9 renewal 10 years out.

If your role in the plugin's CLAUDE.md is Non-lawyer, a consequential-action gate comes first. It asks whether you confirmed the filing with the attorney or foreign associate who made it, or with the relevant registry. The deadline is not set to `filed` without an explicit yes.